**Which values can I give `--type` when adding a session resource from the CLI?**

*Writing a wrapper around `ant` and wondering whether to expose this as an option.*

Only one: on `ant beta:sessions:resources add`, `file` is the sole value that `--type` can take. Version 2 of the `ant` CLI, which uses Claude API version `2026-10-21`, makes the flag optional on that command and sends `file` for you. A wrapper that targets v2 has no choice to offer here and can omit the flag. If the wrapper already passes `--type file`, it keeps working on v2 as written, so there is nothing you have to change.